**Claude Code extension features and their guides**

Claude Code has an extension layer, a set of features you add to customize what Claude knows, connect it to external services, and automate workflows. Those features include CLAUDE.md, Skills, subagents, dynamic workflows, cross-session messaging, MCP, hooks, plugins and marketplaces. Every one of them has a dedicated guide. Each guide supplies three kinds of material: setup instructions, examples, and configuration options. After choosing the feature that matches your goal, go to that feature's guide to learn how to set it up and configure it.